**Returns look self-contained to me. Surely that's one area of a commerce agent I can split off cleanly into its own subagent?**

Returns are the very example that Anthropic's September 2, 2026 commerce agents guide uses to show that commerce domains rarely separate cleanly. A returns flow might need the order history, the current cart, and the product catalog.

Under a design with one subagent per domain, that overlap leaves two outcomes. Either the access is duplicated everywhere, or the work gets handed off in the middle of a task. The guide treats every handoff to a subagent as state-lossy, and it favors a single agent with skills, which are instructions loaded into the agent that already holds the history.